A practical way to run a Claude API message thread (beta) by hand is to set aside, at creation time, the settings that every later request has to echo. That list is `model`, `tool_choice`, `thinking`, `context_management`, `output_config`, the top-level `cache_control`, the `skills` in `container`, `mcp_servers`, and the betas in the `anthropic-beta` header. One exception sits inside `mcp_servers`: a server's authorization token may differ. These are the fixed fields, and any other difference from the create request, including an added or removed beta, returns `thread_fingerprint_mismatch`.